**What exactly makes a token or certificate "unknown" when reviewing a Claude Enterprise MCP tunnel after a leak?**

Two things together: no cluster or host uses it, and no Owner recognizes it. When an item meets both, the Owner revokes it. The exception concerns certificates: if a case for listing another certificate authority (CA) applies, a running proxy might still serve that CA, and you have no record of its fingerprint, the Owner revokes no certificate on the tunnel and contacts your Anthropic account team. Revoked or not, an unknown certificate or token means you go on to respond to a compromised MCP tunnel.